Amara manages a twelve-person sales team and wants to get them talking about how they use AI. Her last attempt, an open "any thoughts on AI?" at the end of a meeting, got silence.

Claude Academy's tutorial "Building AI-fluent organizations" suggests three ways to start the conversation with one team, one for each lever of AI fluency:

- **Mindsets** (what people believe about AI): show the mindsets at a team meeting and discuss which are most important to the work.
- **Skills** (completing complex tasks with AI): ask people for the hardest task they can complete with AI, and how they do it.
- **Access** (what people can use): check what information the organization's AI tools can reach.

The tutorial advises first taking a few private minutes with one team in mind, then picking a starter based on what she notices.